**My automation drives Claude Code in SDK mode. Can it quit by itself once it has gone idle?**

It can. `CLAUDE_CODE_EXIT_AFTER_STOP_DELAY` tells Claude Code how long to wait after the query loop goes idle, and when that time has passed, it exits automatically. The variable suits exactly your case of scripts and automated workflows using SDK mode. Mind the unit, which is milliseconds rather than seconds: a value of `5` would mean five thousandths of a second. For a five-second wait, set this in the shell before your script starts Claude Code:

```bash
export CLAUDE_CODE_EXIT_AFTER_STOP_DELAY=5000
```